**Q: I want Claude to search the web from my iOS app. I figured I'd add web search to the Foundation Models `tools:` array. Is that right?**

No, that array is for something else. The framework's `tools:` array holds client-side tools, which the framework invokes on the device. Web search is a server-side tool, one that runs on Anthropic's infrastructure within a single round-trip. Claude for Foundation Models, the beta Swift package for the OS 27 betas, offers three of them: web search, web fetch, and code execution. You configure them per model with `serverTools:`.

```swift
let model = ClaudeLanguageModel(
  name: .sonnet5,
  auth: auth,
  serverTools: [
    .webSearch(maxUses: 5),
    .codeExecution,
  ]
)
```

Pass that model to `LanguageModelSession` as usual.